A property manager has a tile on his iPhone Home Screen that previews recent messages from an email app connected to Claude. One preview includes a bank account number that a contractor pasted into an invoice email, and he is surprised to see it there.

The tile is a custom widget made with Claude for iOS, a beta feature on the Pro, Max, and Ultra plans. Claude is told not to show passwords or bank, card, or government ID numbers in a widget. That instruction has a gap: text from a connected app can still show one, as his email preview did.

To change what the widget displays, he can ask Claude in the chat where he made it, or open it in Artifacts and type the change in the box at the bottom.